**Exit codes of Claude Code hooks**

The exit code of a Claude Code hook, a shell command that runs automatically on a session event, determines its basic outcome:

- **Exit code 0** means success. Stdout is either processed for JSON or added to context.
- **Exit code 2** means a blocking error. Stderr becomes the error message, and the action is prevented.
- **Any other exit code** indicates a non-blocking error, with stderr shown in verbose mode.